# Vote budgets in math-olympiad: Haiku, Sonnet and Opus compared

In the math-olympiad plugin for Claude Code, a candidate proof is judged by verifiers that see only the clean proof and never the reasoning trace. Each verifier's vote confirms or refutes the proof. The reference file `model_tier_defaults.md` sets the number of verifiers and the deciding thresholds by model tier, without naming model versions.

| Tier | Verifiers | Confirms needed | Refutes needed |
|---|---|---|---|
| Haiku | 7 | 5 | 3 |
| Sonnet | 5 | 4 | 2 |
| Opus | 5 general, plus 12 dedicated | 4 | 2 |

Haiku has the highest bar for rejection. The file considers Haiku verifiers individually noisier, so it raises the refute count above Sonnet's 2, with the warning "don't let 2 confused Haikus kill a correct proof."

Sonnet's numbers come with a two-part justification. Requiring four of five confirms tolerates one flake, while two dissents count as signal.

Opus keeps the same 4-confirm / 2-refute rule for its five general verifiers and adds a second layer. Every pattern in `verifier_patterns.md` gets a dedicated verifier, which yields 12 targeted attacks on the proof. When any of them reports HOLE FOUND, that result counts toward refute.

All three tiers share the pigeonhole exit, which stops voting when the outcome is decided. The file gives this condition:

```
inflight >= confirm_needed + refute_needed - 1
```

Once it holds, the remaining votes carry no information, whichever way they land. Cost is not the reason the file keeps the exit. Launching those extra votes, it says, is pure latency.